Every time Tomás plans a group hiking trip, he opens a dozen web pages about trails and lodges, copies the text, and pastes it piece by piece to Claude. The copying takes longer than the planning, and he wonders whether he has to be the go-between for everything that lives on the web.

The feature to try is the built-in browser in Claude Cowork. Cowork is Anthropic's way to collaborate with Claude on shared workspaces and long-running tasks, and it includes a browser of its own. Because the web part of his trip planning is what slows him down, Tomás should take the task to Cowork and follow the Claude Help Center article "Use the built-in browser in Claude Cowork."